**Claude's memory: context that carries across chats**

Claude's memory is context that persists from one chat to the next. When memory is turned on, Claude takes notes on what a user tells it, and it brings those notes into later chats. A researcher who describes their methods in one conversation may therefore find that a later conversation already reflects that description, if Claude chose to note it.

Two plan conditions apply, and they are separate. On personal plans, memory is on by default. On paid plans, Claude can also search the user's past chats. The first condition concerns the notes that Claude keeps, and the second concerns looking through earlier conversations.

The defining property of memory is who decides what to keep. With memory, that decision belongs to Claude, which judges what is worth keeping from the things the user says. The alternative reverses the roles. The user manages context personally, in a folder of files that Claude can open, and so the user is the one who selects the material.

| Approach | What carries over | Who selects it |
|---|---|---|
| Claude's memory | Notes on what the user has told Claude | Claude |
| A folder of files that Claude can open | The files in the folder | The user |

Both approaches serve the same purpose, which is to keep context available from one chat to the next. The difference between them is whether Claude or the user chooses what that context contains.